**I'm fairly sure that when I mix extracted fields and eyeballed fields, fields.json has to end up entirely in PDF coordinates. Is that right for Anthropic's pdf skill?**

That's right. The Hybrid Approach in the pdf skill's FORMS.md (anthropics/skills repository), used on non-fillable PDFs when structure extraction misses some elements, requires a single coordinate system in fields.json, the file that lists each field's bounding boxes and entry text. Every field is expressed in PDF coordinates, whether it came from structure extraction or from visual estimation, so the pixel-based ones get converted first. The page entry signals this with `pdf_width` and `pdf_height`:

```json
"pages": [
  {"page_number": 1, "pdf_width": 612, "pdf_height": 792}
]
```